A helpdesk bot at a university answers staff questions such as "is Claude on in this channel?" For one lab's channel it finds no record and replies that Claude is off, which may be wrong.

The bot reads from the Claude Tag API, in beta for Claude Enterprise organizations only. Its lists contain only Slack channels that are set up. A channel that isn't set up stores no settings of its own, so it takes whatever its workspace has, including whether Claude is on. Absence from the list says nothing about Claude being disabled.

When a lookup by Slack ID finds nothing, and the Grid's ID also finds nothing in a Slack Enterprise Grid, the bot should read the workspace with `include_inherited` set to `true` and report those values for the channel.